An engineer at an education company runs a live tutoring app on Claude. He also wants to regenerate explanations for a large bank of practice questions, but he worries that this background job will use up the request allowance the live app depends on.

The Message Batches API, Anthropic's service for processing large volumes of queries asynchronously, addresses this. Anthropic lists enhanced throughput as one of its benefits: it offers higher rate limits, so developers can process much larger request volumes, and it does so without impacting their standard API rate limits. A rate limit caps how much traffic a developer can send. Sending the question bank as batches keeps that volume separate from the standard limits that the tutoring app's real-time calls draw on.